**Measuring utilization of a self-hosted runner fleet**

To see how much of a fleet's capacity is in use in a Claude Code self-hosted environment, set the total of active sessions against the total capacity. This job calls for gauges instead of the end-of-session counters, which a scrape can miss when a runner exits right after its session. The two gauges below hold a valid value whenever Prometheus scrapes, whatever the runner's lifetime:

```text
sum(claude_code_self_hosted_runner_active_sessions)
sum(claude_code_self_hosted_runner_capacity)
```

Runners execute Claude Code cloud sessions on your hosts; the feature is in public beta for Team and Enterprise plans.